**Comparison: Five Skill Groups in Anthropic's Small Business Plugin**

Anthropic's Small Business plugin has seven skill groups. Setting aside Finance and Setup & building, five remain, and they differ in size and subject.

**The two groups of eight.** Sales & leads and Marketing are equal in size. Sales & leads holds lead-finder, lead-triage, speed-to-lead, call-list, outreach-composer, grow-pipeline, reactivate and crm-autopilot. Marketing holds ad-manager, canva-creator, content-strategy, social-content-engine, seo-ai-visibility, review-reputation, growth-pulse and marketing-monday. The plugin's README offers different example requests for the two areas: "Find me customers", "Who should I call?" and "Update the CRM" under sales and growth, against "Is my marketing working?", "My ads" and "SEO" under marketing.

**The middle groups.** Operations & hiring has five skills, which are hiring-screener, job-post-builder, inbox-manager, inventory-planner and restock. Customers & proposals has one fewer, with contract-review, grant-rfp-writer, proposal-builder and ticket-deflector. Among the README's other example requests are "Screen these applications", "Go through my email", "Review this contract" and "A customer is upset".

**The smallest group.** Briefings contains only business-pulse and monday-brief.

**What the groups share.** According to the README, none of these names has to be memorized, because the owner describes the need and Claude selects the skill. All of the skills also pause before taking action, so an outreach message is not sent and content is not posted until the owner gives an explicit yes.